Gareth, a portfolio manager, reviews a junior colleague's refreshed spreadsheet for a shipping company. Sales and profit lines show the new quarter, but the borrowings and the number of shares still show the old one. He wants a checklist that covers these as well.

The `model-update` skill in Anthropic's `anthropics/financial-services` repository includes one. In its second step, "Plug New Data", the skill tells Claude to make balance sheet and cash flow updates alongside the income lines. Four items are listed:

- Cash and debt balances
- Share count, including buybacks and dilution
- Capex (capital expenditure), actual versus estimate
- Working capital changes

The stale borrowings in Gareth's file fall under the first item and the stale share figure under the second. Capex is handled as a comparison, with the reported spending set against what had been estimated.